Suppose a Claude agent has a single payment tool, and that tool holds each call until a person approves it. No request reaches the approver unless Claude makes the call, and Claude is instructed not to make it if the system prompt carries the full text of Anthropic's "Payments, account numbers, and financial records" block. Giving the agent a second tool that only requests or queues payments resolves the clash. The alternative is to configure a payment-sending agent: a person approves every payment call, and the two sentences beginning `Never initiate` and `Prepare the payment request` are removed.